Files from one legal matter stay off limits while working on another, unless `Cross-matter context` is set to `on`. For the active matter, context comes from its `matter.md`, and results are saved under `~/.claude/plugins/config/claude-for-legal/corporate-legal/matters/<matter-slug>/`. This applies only when `## Matter workspaces` in the practice-level CLAUDE.md is enabled; in-house users have it disabled by default and get practice-level context. When it is enabled but no matter is selected, the user is prompted to say `practice-level` or run `/corporate-legal:matter-workspace switch <slug>`. Anthropic's corporate-legal `tabular-review` skill gives Claude these instructions.